An administrator wants every parallel Claude Code worker on one model. He set `CLAUDE_CODE_SUBAGENT_MODEL`, yet developers keep getting other models by naming them in prompts or in subagent definitions. He has been sending reminders in chat.

In Claude Code agent teams, an experimental feature enabled with `CLAUDE_CODE_EXPERIMENTAL_AGENT_TEAMS=1`, the spawn prompt's model and the subagent definition's `model` normally outrank that variable. Setting one more variable changes the order:

```bash
CLAUDE_CODE_SUBAGENT_MODEL_FORCE=1
```

With it set, neither the prompt's model nor the definition's model applies. Claude Code takes every teammate's model from `CLAUDE_CODE_SUBAGENT_MODEL` when that is set to anything other than `inherit`, and from the lead session's current model otherwise. The force variable requires Claude Code v2.1.257 or later. The selected model is still checked against any `availableModels` allowlist.